**Q: We like to lock our gateway down, so I captured the `anthropic-beta` values Claude Code sends today and planned to allow only those. Reasonable?**

Don't allowlist them. The `anthropic-beta` header is a comma-separated list of capability values for the request, and the set changes with Claude Code releases, so today's list will go stale. Forward the header verbatim from your LLM gateway to the upstream provider.

Filtering can also break authentication. When a developer authenticates with a claude.ai login, `anthropic-beta` also carries an OAuth capability that the upstream requires. If your gateway strips it, those requests fail with `401`. Check for a filtered or missing `anthropic-beta` header when claude.ai-login users see that status.